A freelance analyst wants the shortest path from nothing to a hosted agent finishing one real task, and he needs to know how his code can tell when it is over.

In Claude Managed Agents, a minimal launch has four steps in order. He creates an agent, the configuration with model, prompt and tools. He creates an environment, the place where the work runs. He creates a session, one running instance of that agent in that environment. Finally he sends a user event, or defines an outcome instead.

From there the service takes over: the agent provisions a sandbox, runs its loop, executes tools and streams events back. The signal that it is done is this event:

```
session.status_idle
```

His code can read the event stream and treat that event as the point where the task is finished.